**Tool results and images: reduce them before the first send**

Tool results and images should be shortened or downscaled before an application first sends them to the Claude API. On models with preserved thinking, such as Claude Opus 5.6 and Claude Haiku 5.5, client code that clears, shortens, or re-encodes something already sent makes the thinking after it invalid. The request then fails the prefix check and can get a 400 error. Clearing old tool results later is a job for context editing.